**Why MCP tools load upfront on some Foundry deployments**

On a Microsoft Foundry deployment hosted on Azure, Claude Code loads Model Context Protocol (MCP) tools upfront and doesn't defer them. The cause is on the server side: the deployment rejects tool search, the feature that otherwise postpones tool definitions until needed, and Claude Code falls back once it detects that. Since the deployment is the one refusing, setting `ENABLE_TOOL_SEARCH` doesn't change the result.